Five fields describe a version of an eligibility list in the Claude API. The publication time, in RFC 3339 format, is `created_at`. The per-version identifier with the `elst_` prefix is `id`. The list's policy attestation key is `policy`, details of the version's file sit in `file`, and the constant `"eligibility_list"` is `type`. Together they make up a `BetaEligibilityList`, and the beta endpoint `GET /v1/user_profiles/eligibility_lists`, which only platforms approved by Anthropic may call, returns these objects in its `data` array.